Oluwaseun maintains observability for a fintech app and sees that the telemetry destination he declared under a beta name now has a stable one. He wants to switch without losing it.

In the Anthropic Terraform provider, telemetry destinations, skills, RBAC groups, and RBAC group members can switch from the beta type to the type without `beta_`. Keeping the resource takes Terraform 1.8 or later. He upgrades the provider and makes the edits its changelog lists, changes the type in the `resource` block and every reference, removes `betas` if the block sets it, and adds a `moved` block:

```terraform
moved {
  from = anthropic_beta_telemetry_destination.example
  to   = anthropic_telemetry_destination.example
}
```

Without that block, Terraform tries to destroy the resource and create another. He then checks the plan and applies the move before any other change. A `moved` block can't return a resource to the beta type.